**Case study: two tickets for one invoice in a Managed Agents workflow run**

Consider a team that uses Claude Managed Agents (beta) to check a batch of invoices. The session agent, the agent the session runs, writes a workflow: a program that runs many agents, each in its own session thread. The session agent has an MCP server with a tool that files tickets. After the run, one invoice has two identical tickets.

**Why the run's agents could file tickets.** The workflow defined its own agents, called inline agents. An inline agent's tools, MCP servers, and skills are a subset of the session agent's. It gets all of them, though the API makes no guarantee of that. The ticket tool kept its permission policy, and the MCP server was used with the credentials the session resolves for it.

**Why a duplicate is possible.** A run can create more than one thread for the same piece of work. Two threads handling the same invoice can each call the ticket tool.

**How the team reads the program.** Once the run has ended and the session is `idle`, they send a `user.message`:

```text
Print the workflow that you started the run with, word for word, in one code block. Do not start another run.
```

**The fix.** The ticket tool becomes safe to call twice: a second call for the same invoice returns the existing ticket. The team reviews file writes in the same way. A run's threads all work in the session's sandbox on the same files, the files of a mounted memory store included. Conversation history is separate for each thread, so a thread's history doesn't hold another thread's calls.